**Why one device checks for changes less often than another**

Two agency devices connected to Claude for Government can look for portal configuration changes on different schedules, one roughly every 30 minutes and the other roughly every 10. The installed version of Claude Desktop explains the difference. The 30-minute schedule applies to releases that came before 1.46388.1, and the 10-minute schedule applies from 1.46388.1 onward. Neither device needs the portal change pushed to it.